A contractor who helped build a library's catalog-search assistant has moved on, and the lead developer can't be sure that no copy of the Claude API key remains on an old laptop. She wants a stray key to be useless outside the library's own network.

An organization IP allowlist fits. The Claude Console added it in beta on November 5, 2026. Once it was set up, requests to covered services from addresses not on the list were refused, which limited where a leaked API key could be used. Entries could be IPv4 addresses, IPv6 addresses, or CIDR ranges (blocks of addresses), up to 1,000 per organization. She would add the ranges her servers send from. The refusal applied to covered services, so she should confirm that the services she uses are among them.